**Letting the agent invoke `us.anthropic.claude-opus-4-6-v1`**

To invoke its default model, the cross-region inference profile `us.anthropic.claude-opus-4-6-v1`, the long-horizon coding agent demo needs IAM access beyond what its CDK stack generated. The lasting repair, marked "Root fix needed" in LEARNINGS.md of `anthropics/riv2025-long-horizon-coding-agent-demo`, is changing `infrastructure/lib/claude-code-stack.ts` to `us.anthropic.*` or a wildcard that covers both prefixes. The immediate remedy is an inline policy granting `bedrock:InvokeModel` and `bedrock:InvokeModelWithResponseStream` on these resources:

```json
"Resource": [
  "arn:aws:bedrock:*::foundation-model/us.anthropic.*",
  "arn:aws:bedrock:*::foundation-model/anthropic.*",
  "arn:aws:bedrock:*:<ACCOUNT_ID>:inference-profile/*",
  "arn:aws:bedrock:*::foundation-model/*"
]
```